Wrong or outdated entries are to be expected in a research roadmap that only shows where to look, and law clinic students are warned of this before they read any lead. The warning says that no citation in the document has been verified, that checking currency, applicability and accuracy is the student's job, and that the student locates the actual cases. It sits at the top of the output under the title "RESEARCH ROADMAP — LEADS, NOT AUTHORITIES", as specified by the `research-start` skill of the legal-clinic plugin in Anthropic's claude-for-legal repository.